**Confirm the gateway routes your models (Claude Code rollout, step 1)**

"Confirm the gateway routes your models" is the first step of an LLM gateway rollout for Claude Code. You send a minimal request using `<gateway-key>`, an administrative, test or developer key the gateway accepts, and a Claude model name the gateway routes. If the gateway has no separate admin credential, issue yourself a developer key first. In Bash or Zsh, replace the example URL and both values:

```bash
curl -sS -w '\n%{http_code}\n' -X POST "https://llm-gateway.example.com/v1/messages" \
  -H "Authorization: Bearer <gateway-key>" \
  -H "anthropic-version: 2023-06-01" \
  -H "content-type: application/json" \
  -d '{"model": "claude-sonnet-4-6", "max_tokens": 1, "messages": [{"role": "user", "content": "."}]}'
```

Repeat it for each model name Claude Code will request, including its background model.